**For a tool-using Claude app, is checking the model's tool calls against fake tools just as good as running the real thing?**

It is the second choice. The preferred approach is to run the app's real entry point (the function, endpoint or script that handles a user input) and measure real outcomes whenever that is possible.

Stubbing, which replaces tools with stand-ins, is a fallback for flows that cannot be run safely or reproducibly. With stubs in place, you grade the model's tool calls and response text, and the downstream effect goes unmeasured. Accept that trade only when tools have real-world side effects or rely on live external state that has since changed.